Contract numbers at an elevator maintenance company live in its field-service database, where dispatchers add and change them daily. An office manager retypes them as labels on claude.ai projects, falls behind, and now faces several hundred projects still unlabeled.

This is a case for setting project tags through the Admin API. A project tag, in beta for Claude Enterprise organizations, is a label on a claude.ai project, such as the tag key `cost_code` set to the value `CC-4410`. When codes are kept in another system and claude.ai should match it, or when there are too many projects to tag by hand in claude.ai, the organization's own systems can set the tags.

The company's developer writes a sync job that reads from the database and sets each project's values with an Enterprise Admin API key. An organization owner still creates the tag key itself in claude.ai.